**If we don't know a customer's notification window, I figure the Claude for Manufacturing NCR skill falls back on 48 hours. Is that how the deadline works?**

It does not. When a nonconforming part has reached a customer, the `ncr-writeup` skill in Anthropic's Claude for Manufacturing plugin records `notification_deadline` as a timestamp with its time zone. The value is computed from `found_at` plus the contractual window, and it goes at the top of the escape notification draft. Where the contractual window is not known, the skill tells Claude to say so, to avoid guessing, and to ask where the customer's terms are recorded. Its reason is that "an invented 48 hours that is really 24 is worse than an open question."